A fourth-grade teacher wants lesson materials she can open in Word and tweak herself, changing a vocabulary word here or a worksheet prompt there, and she wonders what form the finished files will take.

The `k12-lesson-plan-creation` skill, which builds classroom-ready, standards-aligned lesson plans, lives in the GitHub repository anthropics/k12-teacher-skills and is included with Claude for Teachers. It has a delivery route called the "Word path", specified in the skill's file `rendering/docx.md`. On that path every document is delivered as an editable Word file. No artifact is made and no Claude Doc is made, so the teacher's lesson plan, student materials and any other documents all arrive as `.docx` files. Each one comes from the skill's render script, which produces a Word document for every document listed in the lesson's `lesson.json` file.